**Finding out which Claude Code mod hook failed**

To learn which mod failed, on which event, and why, look for the single line Claude Code writes about the failure. It carries all three details together. For a mod named `my-mod` whose `tool.call` hook threw an error with the message `boom`, the line reads `my-mod: tool.call hook skipped: threw Error: boom`. Where to look varies from one session to another.